The Anytime Testing Machine, Pratham's Claude-powered practice assessment system, was calibrated jointly by Anthropic and Pratham. The two teams met one to two times per week over several months, working on every stage of the pipeline as well as on integrating the model. Grading accuracy began at around 30% when measured against expert-reviewed benchmarks. Iterative prompt refinement and evaluation design raised it to roughly 80% alignment with content experts on rubric-based scoring.